**Why would handing back part of a picture help, when the model already has the whole thing?**

*Skeptical. A zoom tool for Claude Fable 5.1 sounds redundant.*

The tool returns more than a slice: an image-cropping tool takes a chosen region and sends it back cropped and enlarged. Claude Fable 5.1 can then study specific details, say the legend or an axis of a dense chart, in more depth. The tool also scales test-time compute, the computation spent while answering, with image tokens. This fits how Claude Fable 5.1 handles complex visual inputs best, by analyzing, cropping, and visually verifying in steps. A cropping tool helps by itself, while the full benefit needs an agent with a container holding the raw images and libraries such as PIL and OpenCV.